A document, a dashboard, a prototype and a small interactive tool look like different things, yet when Claude builds any of them for a user they share one name. Kevin Martin's December 16, 2026 article about the Claude Code team groups them all under the word artifact, meaning whatever Claude makes for you. Martin notes that many types can be created before sorting them by how long they stay useful.